Ingrid, head of growth at a logistics firm, has gathered search findings about the company site and now has to report them. The chief executive wants a written summary, a quarterly meeting needs slides, and her own team just wants a quick chat message.

She collected the findings with Rampify, an SEO and AI search visibility plugin in the Claude marketplace, so she can ask Claude to do the drafting. Rampify's listing says Claude can turn what Rampify captures into an exec memo, a slide outline or a Slack update, written in the company's tone. The three formats match her three audiences: the memo for the chief executive, the slide outline for the meeting, and the Slack update for the team. Rampify supplies the captured material, and Claude shapes it into each format.